Before any connected tool is searched, a user's plain-language question has to become concrete queries that chat, a wiki or a task tracker can run. Anthropic's enterprise-search plugin gets there in three ordered steps: first work out what type of question it is, then pull out the components to search on, and finally write at least one targeted sub-query for every available source. The plugin's search-strategy skill lays out this sequence under the name query decomposition.